**Q: Does ChatPlace use Claude internally?**

It does, in engineering, marketing and support. In Anthropic's case study, ChatPlace, which sells AI tools to Instagram creators, reported roughly 3x faster engineering velocity, with Claude Code working across architecture, code generation, debugging and documentation. The marketing team produces ChatPlace's own content with Virale, the same AI content agent that the company offers to creators. Customer support runs on Claude connected to the live backend. CEO Ilia Pankratov put it this way: "We built the tools, and we run on them ourselves."